Suppose only one team should use a particular connected system through Claude. Whether a setting can enforce that depends on the plan. A Team organization has to rely on its written AI use policy, because every staff member gets access to a connector once it is added. An Enterprise organization can give a whole connector, or just certain actions inside it, to chosen groups. The Enterprise feature that does this is custom roles.